**Q: A colleague told me to use `/check-tools` to see tool versions in a Claude Code cloud session, but it doesn't seem to be a slash command. What am I missing?**

Drop the slash. In a Claude Code cloud session, `check-tools` is a shell command installed on the session VM, not a command you type with `/`. Claude runs all VM commands for you, so ask in your prompt: "run `check-tools`". It reports the versions of most pre-installed tools.

It doesn't cover everything. Ruby, PHP, bun, PostgreSQL, and Redis are examples of tools it leaves out. For those, ask Claude to run the tool's own version command. For PostgreSQL, that is:

```bash
psql --version
```